Anthropic's field events sheet, a data source for Adam Ward's Claude Code sales digest, had its columns rearranged three times in six weeks. Ward's team responded by changing the prompt so that every run opens by reading the sheet's header row and verifying the column map before composing anything. A hard-coded "look at Column C" gave way to an instruction along the lines of "Look at the column with the event URL."